**Steps of the Zoom User OAuth flow**

Zoom User OAuth (the Authorization Code flow) proceeds in seven steps, as laid out in the authentication-flows guide of the partner-built Zoom plugin for Claude. It begins when the user clicks "Connect to Zoom" and ends with the app refreshing its token after expiry:

```
1. User clicks "Connect to Zoom"
2. Redirect to: https://zoom.us/oauth/authorize?response_type=code&client_id=XXX&redirect_uri=YYY&state=ZZZ
3. User grants permission
4. Zoom redirects to callback: https://yourapp.com/callback?code=AUTH_CODE&state=ZZZ
5. Exchange code for tokens
6. Use access_token for API calls
7. Refresh when expired
```

The callback carries two parameters, `code` and `state`.